**Three write mutations in the TRES MCP GraphQL API, compared**

The tres-settings-management skill, part of the TRES Finance plugin for Claude Code, directs Claude to three different mutations depending on what is being changed.

| | `setOrganizationSettings` | `setPlatformSettings` | `setPlatformCollectionStatus` |
|---|---|---|---|
| Target | Settings for the whole organization | One blockchain or exchange, optionally one wallet | Turning platforms on or off |
| Main input | The fields to change, such as `costBasisStrategy: FIFO` | `platform` (required), `internalAccountId` (optional), plus fields to change | A `platformCollectionStatuses` list |
| Field discovery | `introspect("setOrganizationSettings")` | `introspect("setPlatformSettings")` | Not described |

The first two work as patches. A call to `setOrganizationSettings` alters only the fields it names and leaves the rest untouched; `setPlatformSettings` merges the included fields and preserves existing values. In the platform mutation, supplying `internalAccountId` narrows the change to a single wallet, while leaving it out makes the change platform-wide.

For simply enabling or disabling a platform, the skill says to use `setPlatformCollectionStatus` and not `setPlatformSettings`. Several platforms fit into one bulk call, and the response carries `success`:

```graphql
mutation {
  setPlatformCollectionStatus(
    platformCollectionStatuses: [
      { platform: ARBITRUM, enabled: true }
      { platform: POLYGON, enabled: false }
    ]
  ) {
    success
  }
}
```

Organization changes come with a fixed procedure. Claude is told to fetch the present values, lay out a before/after comparison table, flag any high-risk settings, obtain the user's approval, run the mutation, and finish by displaying what the API returned.